**A colleague told me that pages shared through the Send plugin don't carry Claude branding, and that it's pitched against Gamma. Did she get that right?**

She did. Send's Claude marketplace listing describes the plugin as "an Artifacts & Gamma alternative with zero Claude branding." It makes a second comparison too: for building prototypes and widgets, it calls itself a "Lovable/Bolt/v0 alternative." Beyond those comparisons, the listing says you can build sales pitch decks, develop websites and write supporting code for web applications. Keep in mind that this positioning comes from the listing's own description of Send, a plugin that publishes HTML made in Claude as a sharable link.